Soon after a Claude Code update, developers at a manufacturing company report failed secure connections. The network engineer, Oleg, is puzzled, since the company's home-made root certificate has been in everyone's trust store for years.

He should inspect how that certificate was issued. Claude Code 2.1.347 (December 14, 2026) made a breaking change to TLS, the protocol that secures connections. It refuses trusted root and intermediate certificates that aren't marked as a certificate authority, and also those that are limited to another use. Being trusted on the machine is not enough to get such a certificate accepted.

The fix has two parts. Oleg reissues the offending certificates, and he removes the old copies. He should check the intermediate certificates in the chain as well as the root, because the rule covers both kinds.